An operations lead at an online grocer is filling in the Console form to deploy a stock-checking agent against the sandbox the company hosts itself. She wants it to carry notes about suppliers, yet the form shows no option for attaching them.

Claude Managed Agents deployments that target a `self_hosted` environment obey the same resource rule as sessions do. `memory_store`, the Anthropic-hosted store that would hold those supplier notes, is the only accepted resource type, while `file` and `github_repository` are refused. The missing option is a limit of the form: the Console deployment form doesn't offer memory stores for self-hosted targets.

She should attach the memory store through the API or an SDK. The worker serving the environment must also be the Python, TypeScript or Go `EnvironmentWorker`, which downloads the store to `/mnt/memory/<store-name>/`; the `ant` CLI worker won't mount it.